Marco, a mobile developer, asks Claude in Slack to investigate a crash, then remembers a stack trace he forgot to include. Claude has posted "Still waiting for available capacity — your request is queued and will start automatically." His instinct is to start over in a new thread with the full details.

That would slow him down. In Claude Tag, this message means the session was already created and is still waiting for compute to run it, on either an Anthropic-hosted or a self-hosted environment. A new thread only queues a second session behind the first. Marco should paste the stack trace as a reply in the same thread, because replies there are picked up automatically. The queued session normally starts on its own on an Anthropic-hosted environment, and on a self-hosted one it starts once a runner claims it.